**How do we control which websites the built-in browser in Claude Desktop can use?**

Claude Desktop v2.2553.0 (2026-09-17) added four MDM keys for this. `builtinBrowserEnabled` (boolean) allows the built-in browser. `builtinBrowserDefaultDomainPolicy` sets the default site policy, either `allow` or `block`. `builtinBrowserAllowedDomains` and `builtinBrowserBlockedDomains` are string arrays that list allowed and blocked sites. Those are the names for plist or registry deployment. In JSON, for local-file or bootstrap remote configuration, the same settings sit under `builtinBrowser`:

```json
{
  "builtinBrowser": {
    "enabled": "<boolean>",
    "defaultDomainPolicy": "<allow|block>",
    "allowedDomains": ["<string>"],
    "blockedDomains": ["<string>"]
  }
}
```